Guardrails, in the merchant agent of the open-source Claude for commerce blueprint, are the store's limits on proposed writes. Examples include the maximum price move, promotion depth, restock size, campaign budget, and protected fields. Each one is checked twice: when a change is staged for the operator to preview, and again when the change is applied. Price and promotion recommendations from the agent stay inside these guardrails and arrive with a margin preview.